An array appears for `instructions` where `enabled`, `environment_id`, `guest_policy`, `model` and `reply_mode` each have a single object, so a parser needs to handle the two shapes. In every case the object looks like `{"slack_channel_id": "slack_channel_id", "type": "slack_channel"}`. These six per-setting entries make up the `sources` object in the example response of Update Slack Workspace, the Claude API's beta endpoint for changing a Slack workspace's stored Claude Tag settings.